**Getting the total cost into Claude Desktop's status line**

An administrator who wants the total cost in US dollars available to a status line program first needs `inferenceModelPricingEnabled` turned on. Claude Desktop then hands the value to the program as `cost.total_cost_usd`. With that pricing key off, the field is not passed. The program itself is the one configured in the managed key `sessionStatusLine`, and it began receiving this field in v5.1231.0, released 2026-11-10.